`auth.claude.com` will take a JWT as proof of your app's identity as long as it comes from your identity provider and fits the match you configured. In signing in with Claude (beta), a wide match thus admits tokens that you didn't intend to admit. Tighten it as far as your back end permits, either with claim conditions under **Advanced match options** or, for the token's `sub` claim, with the **Subject pattern**.